The concept-map template is part of the playground skill in Anthropic's Playground plugin for Claude Code. It is intended for learning and exploration, and it covers concept maps, knowledge gaps, and scope mapping. Like the skill's other templates, it describes a common type of playground, which is a self-contained HTML file with controls, a live preview and a prompt output.